**`injection_location`, `injectionLocation`, `InjectionLocation`**

These are three spellings of one environment variable credential field in Claude Managed Agents: `injectionLocation` in Java and PHP, `InjectionLocation` in C# and Go, and `injection_location` otherwise. A self-hosted server treats the field as mandatory and accepts a single value, written in JSON as:

```json
{"header": true}
```

A request with another value, or without the field, is refused with a `400` error that names it.